**Verifying payment mandates in the fraud-review notebook**

When Anthropic's fraud-review notebook for MongoDB Atlas and Claude Managed Agents needs to verify mandates under the Agent Payments Protocol (AP2), it calls `verify_mandates` and acts on the resulting verdict. The cryptography stays out of the notebook, which treats it as a black box. Signing and verifying are both done with ES256 JWTs, and the code behind them is imported from the claude-cookbooks `mongodb_on_cma` package, where it lives in `ap2_mandates.py`.